**Q: I've maintained Ruby codebases for years, and I care about restructuring more than lookup. Am I correct that the Ruby LSP plugin for Claude Code can refactor as well as navigate?**

Yes, it does both. For navigation, the Ruby LSP plugin offers find references and workspace-wide symbol search. For refactoring, it offers rename symbol, extract-to-variable and extract-to-method refactorings, and code actions for quick fixes.

Once the plugin is enabled, these capabilities can be requested in plain language. Its Claude marketplace listing gives "find all references to UserController" as a navigation example and "rename the Invoice module across the project" as a refactoring example. The plugin provides all this by integrating the Ruby Language Server into Claude Code.